**Per-tool config overrides for Claude's browser tools**

Config overrides for browser tools in the Claude Messages API are defined tool by tool, with a separate object type for each of these three. The overrides for `file_upload` are in `BrowserFileUploadConfig`, those for `double_click` are in `BrowserDoubleClickConfig`, and those for `close_tab` are in `BrowserCloseTabConfig`. Each of these type names starts with `Browser`, continues with the tool's name, and ends with `Config`.